**Big picture, please: how many moving parts sit between "ask Claude for a Word file" and having that file on my disk?**

Three, when you use a pre-built Agent Skill (an Anthropic-provided capability for a document format) through the Claude API.

1. **Request.** Send a Messages API call that names the Skill in `container.skills`, here `docx`, and enables the code execution tool in `tools`. The model has to support code execution, as `claude-opus-5-6` does.
2. **Find.** The document is saved as a file in the code execution container, and the response carries a reference to it. Read the file ID from that reference.
3. **Fetch.** Pass the ID to the Files API. In the Python SDK the call is `client.files.download(file_id=file_id)`.

The `pptx`, `xlsx` and `pdf` Skills follow the same three steps.